`repository` is the field in a Claude Code plugin's `plugin.json` manifest that gives the location of the plugin's source code repository. It accepts either a URL string, such as `"https://github.com/user/plugin-name"`, or a more detailed object. In the plugin-dev plugin's manifest reference, the object form has three keys: `type`, `url` and `directory`.

```json
{
  "repository": {
    "type": "git",
    "url": "https://github.com/user/plugin-name.git",
    "directory": "packages/plugin-name"
  }
}
```